"Can we measure this without touching live players?" asks the producer of a chess-coaching service on Claude Fable 5.1. The team suspects that its code alters old turns and invalidates the model's earlier reasoning, but nobody wants an experiment running on paying users.

Preserved thinking allows exactly that separation. The Claude API checks each replayed `thinking` block against the `system` prompt, `tools` and messages that produced it, and the enforcement field (`drop_block` or `error`) opts in one request at a time. The team can take a slice of saved conversations, replay them from a test script with `drop_block` set, and count `prefix_binding_mismatch` entries, which mark edits to earlier content. Live requests that lack the field stay untouched.

The same property is a hazard in reverse: copying the field into production code opts in every request that carries it, so that step waits until the history edits are fixed.